**While cleaning up a leaked connect token we found our MCP tunnel's CA revoked. I assumed certificates always get fixed first. Right?** *Claude Enterprise, and every call is failing.*

In this case the tokens come first. When a connect token has leaked and the tunnel's certificate authority (CA) was also revoked, the Owner creates new connect tokens, the engineer deploys one to each cluster or host that used the leaked token, and only then is the revoked CA replaced. The failing calls come from the revocation: requests fail immediately on any install that still uses a revoked CA, until an Owner adds it again or you replace it. Never add a CA again if its key could be exposed.